**Deleting the first message of a Claude Tag thread**

Deleting a thread's first message has a specific effect on Claude Tag, the Claude app for Slack: Claude stops working in that thread and the session closes. This differs from deleting a reply further down the thread, which doesn't reach Claude at all. It also differs from editing a message, which arrives as a new update and never undoes work already in progress.